**How do I tell whether "Deploying Claude Enterprise with Confidence" is aimed at my role? I'm the person who ends up fiddling with our admin settings all the time.**

Your description matches the intended learner of this Claude Academy course. It is written for the person who sets Claude up for a company, keeps it running, and is in the admin console every week. The typical weekly tasks it names are opening connectors, reading the analytics dashboard, deciding which team gets access next, and revisiting spend caps. If that is how your week looks with Claude Enterprise, the course is meant for you, whether your company is before provisioning, mid-pilot, or rebuilding.